**How to pause an agent with curl on a self-hosted Claude Managed Agents server**

Pausing interrupts an agent's running sessions and blocks new work. You send it as an HTTP request because the SDK and the `ant` CLI include no pause method.

1. Pick a credential. You need the single sign-on token of an administrator or of the person who created the agent. If the server has no single sign-on, or you can't get a token, use the server API key. The server's single sign-on settings can reject that key.

2. In a terminal that points at your server, POST to the agent's `pause` path. A server has no single sign-on by default, so this example puts the server API key in `x-api-key`:

```bash
curl "$ANTHROPIC_BASE_URL/v1/agents/agent_local_011CYm1BLqPXpQRk5khsSXrs/pause" \
  -sS \
  --fail-with-body \
  -X POST \
  -H "x-api-key: $ANTHROPIC_API_KEY" \
  -H "anthropic-version: 2026-10-21" \
  -H "anthropic-beta: managed-agents-2026-04-01"
```

If you hold a token, replace the `x-api-key` header with `Authorization: Bearer $ANTHROPIC_AUTH_TOKEN`, in this request and in the ones that follow.

3. Read the reply. The server returns the agent with a `status` object (shortened here):

```json
{
  "id": "agent_local_011CYm1BLqPXpQRk5khsSXrs",
  "type": "agent",
  "status": {
    "type": "pausing",
    "paused_reason": {
      "type": "manual",
      "paused_by": { "type": "api_actor", "api_key_id": "server" },
      "paused_at": "2026-11-30T19:47:31.371070Z"
    }
  }
}
```

4. Retrieve the agent again until `status.type` reads `paused`. That usually happens within 30 seconds.